**Quarterly review is coming up. Can one call to Claude's usage and cost reporting cover July through September?**

No. The Usage and Cost Analytics API (in beta) caps each request at 31 days, and the cap applies to both `/v1/organizations/analytics/usage` and `/v1/organizations/analytics/cost`. For a quarter, send three requests, one per calendar month, and combine the results yourself.

Two cases follow different limits. With `time_bucket_width=1m`, which splits results into per-minute buckets, one request can span at most 24 hours. A request that groups by claude.ai project or project tag has its own limits on the date range, the time bucket, and `ending_at`, so check those before assuming that the 31-day figure holds for such a query.